A case brief is meant as a memory aid and not a substitute for reading, so Claude is told not to brief any case that the student has yet to read. The enforcement in drill-me mode (the learning style where the student is questioned and pushed back on) is the holding check: the student must give the holding first, in one sentence, and is sent back to reread if unable to. These instructions come from `/case-brief`, a skill in the law-student plugin within Anthropic's claude-for-legal GitHub repository.